**Cache writes cover what was sent in**

A cache write on the Claude API stores content from the request that triggered it and leaves out the response. The second call of a tool-use loop with thinking shows this:

```text
Request 2:
User: ["What's the weather in Paris?"],
Assistant: [thinking_block_1] + [tool_use block 1],
User: [tool_result_1, cache=True]
Response: [thinking_block_2] + [text block 2]
```

With the prompt caching breakpoint on `tool_result_1`, the entry holds the user message, `thinking_block_1`, the `tool_use` block and `tool_result_1`. Neither `thinking_block_2` nor text block 2 is included, because both were generated in reply.